**How to make Claude Code wait for fresh server-managed settings at startup**

Server-managed settings are organization settings that Claude Code fetches remotely. By default, a developer might begin a session before that fetch succeeds. The managed setting `forceRemoteSettingsRefresh`, a Boolean that defaults to `false`, closes this gap.

1. Add the key to an MDM profile or to the managed settings file (`managed-settings.json`):

   ```json
   {
     "forceRemoteSettingsRefresh": true
   }
   ```

   These locations matter on a developer's first launch. No server-managed settings have arrived at that point, so the key has to be on the machine already for the block to apply.

2. Leave the ranking of your managed sources as it is. Claude Code honors a `true` for this key from any admin-controlled managed source, including one that is not the highest priority.

3. Tell developers what will change. The CLI holds startup until it has freshly fetched the server-managed settings. When the fetch fails, Claude Code exits, and it does not continue with cached settings or with none.

Two cases fall outside the block. A session that doesn't fetch server-managed settings starts without waiting. The `claude auth` subcommands are also exempt, so a developer whose expired credentials are causing the fetch to fail can still re-authenticate.

One kind of session waits without this key. A Cloud gateway session waits even when `forceRemoteSettingsRefresh` is unset, and it exits if the gateway can't be reached.